`message_stop` is the last event in the flow of a Claude Messages API stream, and `message_start` is the first. The opening event contains a `Message` object whose `content` is still empty. The content blocks come next, and at least one `message_delta` event follows those blocks before the closing `message_stop` is sent.